Screenshots are circulating among fans of a sports streaming service. Users paste elaborate role-play scripts into its billing help chat, trying to make the Claude-based bot write crude jokes about rival teams' supporters. The developer's stopgap is a sentence in the prompt asking the bot to behave.

Attempts like these are jailbreaks: users exploiting model vulnerabilities to generate inappropriate content. Although Anthropic describes Claude as inherently resilient to misuse, a deployed customer support chatbot benefits from additional guardrails, and jailbreak mitigation is one of them.

Two methods that fit are harmlessness screens and input validation. A harmlessness screen checks for harmful content, and input validation checks what the user submitted. The developer adds both to the application around the Claude API call, so that the pasted scripts meet a check beyond the prompt. The aim is to prevent users from steering the billing bot into inappropriate output.